**Q: When I ask the Data Engineering plugin to build a new Airflow pipeline, what process does it follow? I've been burned by broken DAGs reaching production before.**

New DAGs (Apache Airflow's pipeline definitions) are written through a guided workflow of six steps: Discover → Plan → Implement → Validate → Test → Iterate. Implementation is the third step, after discovery and planning, and validation and testing follow it before you iterate. For your concern about broken DAGs, the Data Engineering plugin in the Claude plugin marketplace includes built-in validation commands, which its listing says catch errors before you deploy. A request such as "Create a new DAG that ingests data from S3 into Snowflake every hour" is one of the listed ways to ask for a new DAG.